**Keeping a Claude Code cloud run off certain branches**

A GitHub rule can fail to stop a push from an automated Claude Code run when the GitHub access you connected is able to bypass that rule, because GitHub evaluates the push under that access. To restrict where a run may push, set the limits on GitHub itself and make sure they bind the connected access. The tools for this are branch protection rules or rulesets, and they govern pushes from cloud scheduled tasks, the research-preview Claude Code feature previously named routines.